**Tracking an organization's token usage over time**

An organization that wants to follow how its token usage on Claude moves over time, across a date range, can get that view from a Legacy endpoint in the beta organization Analytics API of the Claude platform.

```
GET /v1/organizations/analytics/usage_report
```

The path ends in `usage_report`, and the method is GET. This operation is titled Get Token Usage Over Time, and its description in Anthropic's API reference begins with the tag [Legacy].